Someone who wants to build a full-stack web or mobile application from inside Claude, describing it in natural language, can use a marketplace plugin made for that job. Its listing names three activities that happen directly from Claude: creating an application, updating it, and managing it. The plugin is Replit, which works through Replit's MCP (Model Context Protocol) server. Its Claude marketplace entry carries the tagline "Turn ideas into apps and websites instantly".